When the booking system of a hair salon refuses a slot, the salon's chat tool returns the refusal text as if it were a normal answer. The developer wants Claude to receive it as a failure.

With the Anthropic TypeScript SDK's beta tool helpers, the way to report a tool failure to the model is to throw `ToolError` from the tool's `run` function. Give it a string or text blocks, because the Claude API rejects an error result with any other content.

```typescript
import { betaZodTool } from "@anthropic-ai/sdk/helpers/beta/zod";
import { ToolError } from "@anthropic-ai/sdk/resources/beta/messages";
import { z } from "zod";

const bookTool = betaZodTool({
  name: "book_slot",
  inputSchema: z.object({ time: z.string() }),
  description: "Book a haircut slot",
  run: async (input) => {
    const result = await bookSlot(input.time); // the salon's own function
    if (result.error) {
      throw new ToolError(`Booking failed: ${result.error}`);
    }
    return `Booked for ${input.time}`;
  }
});
```

Should `bookSlot` throw a plain `Error`, its message is converted to a text content block.